Not every customer of a platform on Amazon Bedrock needs the same setup. When a company that serves Claude to its own end customers onboards one into Enterprise Frontier Safeguards (EFS), it isolates that customer in a dedicated Bedrock project, and each request names both the project and the linked user profile. A customer outside EFS skips the project entirely. The one thing that the platform attaches to that customer's requests is the user profile ID, which identifies the customer to Anthropic.